An open-source maintainer, Beatriz, asked Claude Code to keep fixing lint errors but capped the effort so it wouldn't run all night. In the morning the work has stopped, some errors remain, and her terminal shows `Goal ended by its own stop rule`.

That message comes from the `/goal` command, which keeps Claude working until a completion condition is met. It means the goal reached a limit or exit written into its condition, such as `or stop after 20 turns`. The message doesn't promise that the task is complete, and the work may be unfinished.

Beatriz reads the reason printed under the message to see what's left. To have Claude continue, she sets the goal again with a new limit:

```text
/goal the lint step is clean or stop after 30 turns
```